**I recall that the per-element masking attribute in the Zoom Cobrowse SDK works on a plain `div` and not only on form inputs. Am I remembering correctly?**

You are. Masking hides sensitive information from agents, and for an individual HTML element you apply it by adding `data-cobrowse-mask="true"` to that element. The Cobrowse SDK features reference in the partner-built Zoom plugin for Claude demonstrates the attribute on three elements: a text input used as an SSN field, a password input and a `div`.

```html
<!-- Add data attribute to sensitive fields -->
<input type="text" data-cobrowse-mask="true" placeholder="SSN" />
<input type="password" data-cobrowse-mask="true" />
<div data-cobrowse-mask="true">Sensitive content</div>
```

The attribute name and its value, `"true"`, are identical in all three cases.